A parent volunteer helping in the science lab notices three different handouts and worries that some children are doing a lesser experiment.

In the science worksheets of Anthropic's `k12-lesson-differentiation` skill, the investigation is the same for all three tiers, and the supports and extensions differ.

The Below tier has the same phenomenon and investigation as the At tier, with embedded scaffolds that fade from task to task. It includes a structured observation sheet, a partial model template, and a CER (Claim, Evidence, Reasoning) sentence support at header level.

The At tier keeps the source worksheet, preserved or lightly reformatted, with a standard CER prompt.

The Above tier has the same investigation plus an extension prompt, and its CER task adds a counter-argument or rebuttal prompt.